**Turning on telemetry without changing application code**

A production Claude Agent SDK application can start exporting OpenTelemetry data with no code change. Telemetry is controlled by environment variables, and the Claude Code CLI child process receives your application's environment by default. Export the variables in the container, shell, or orchestrator ahead of startup (a Dockerfile or Kubernetes manifest works), and each `query()` call uses them without any `options.env` value. This is the process environment approach, the one recommended for production.